**I already have a MakeBox login, so I assume the AI Social Hub plugin for Claude comes with it at no extra step. Right?**

Not entirely. A MakeBox sign-in is part of the setup, but it isn't the whole of it. The listing for AI Social Hub by MakeBox gives two steps: sign in to MakeBox, then connect your CRM location. It also states that "MCP access is a separate subscription." MCP access is therefore not something to assume you have just because you can log in. Before relying on the plugin, check that you hold that separate subscription in addition to your MakeBox account.